The command `/claude-api build-eval` belongs to the `claude-api` skill and starts the process of building an eval for an application powered by Claude. An eval here is a repeatable test that shows whether the app is working. The command accepts an optional argument, which is read as the user's answer to the workflow's first question: what do they want to measure?

```
/claude-api build-eval the summarizer
```

With an argument like this one, the workflow confirms that the summarizer is the target and does not ask the opening question from scratch.